**Telling workflow threads from other new threads**

New threads in a Claude Managed Agents (beta) multiagent session may belong to a dynamic workflow run, which handles work split into many pieces, or may have nothing to do with one. A client can separate the two cases at the moment a thread appears. A run id means the thread is part of that run, and `null` means it is not. The value sits in `workflow_run_id` on the event that announces each new thread, `session.thread_created`, delivered on the session stream.